A catering company's in-house programmer drafted a schema for reading food labels with bare field names such as `cholesterol`. A colleague reviewing it asked whether that number meant grams or milligrams, and whether it covered one serving or the whole box.

The Claude Cookbook's vision-with-tools recipe for the Claude API (Python, `claude-opus-5-5`) settles those questions inside the tool definition. Each property in the `input_schema` of its `print_nutrition_info` tool has a `description` that states both unit and basis. Calories are per serving. Total fat, total carbohydrates and protein are in grams per serving. Cholesterol is the one field measured in milligrams per serving.

```python
"total_fat": {
    "type": "integer",
    "description": "The amount of total fat in grams per serving",
},
"cholesterol": {
    "type": "integer",
    "description": "The amount of cholesterol in milligrams per serving",
},
```